An engineer at a podcast-transcript startup wants a Kubernetes worker to call the Claude API using its cluster identity. She has the cluster's token in hand and needs a checklist of what to create on Anthropic's side first.

Workload Identity Federation requires three resources, all configured in the Claude Console before any workload can federate:

- A service account (`svac_...`), the non-human identity the worker will act as.
- A federation issuer (`fdis_...`), which registers the cluster's OpenID Connect identity provider with the organization.
- A federation rule (`fdrl_...`), which connects the issuer to the service account.

Read together, the three say: "tokens signed by issuer X, with claims that look like Y, may act as service account Z." For her, X is the cluster, Y describes the transcript worker's token claims, and Z is the account she creates for it.